Does a tool's schema disappear as soon as a Claude API request finishes? Not when Claude's inputs to that tool are being enforced against it. The schema can remain cached temporarily, for as long as 24 hours after the most recent use. A `search_flights` schema that an agent last used on Monday at noon could therefore stay cached until Tuesday at noon. The behavior belongs to strict tool use, the feature enabled with `strict: true` on a tool definition.